A machine learning engineer at an agriculture software company usually gives her Azure model deployments friendly nicknames. Now she is preparing models for an automated security scanner and asks how many it needs and what to call them.

The Claude Security plugin's GitHub Action on Microsoft Foundry needs three models, each deployed under its own name:

- `claude-fable-5-2`: Claude Fable 5.2 runs the scan, unless the `model` input names another model.
- `claude-sonnet-5`: Claude Sonnet 5 runs supporting steps and auto mode's classifier, which checks the scan's commands.
- `claude-opus-4-8`: Claude Opus 4.8 is the fallback in a Fable scan, for the classifier too.

She skips the nicknames and uses these exact names. At the first deployment she accepts the Marketplace terms. The workflow then passes `default_sonnet_model: claude-sonnet-5` and `default_opus_model: claude-opus-4-8`.